Handing an AWS access key and secret key directly to the beta client for Claude Platform on AWS takes care over spelling. Rust uses `Auth::provider()` with `aws_credential_types::Credentials`. C# sets `AwsClientOptions.AwsAccessKey` and `AwsClientOptions.AwsSecretAccessKey`. Java calls `.awsAccessKey()` and `.awsSecretAccessKey()`, Go sets `AWSAccessKey` and `AWSSecretAccessKey`, and TypeScript and PHP use `awsAccessKey` and `awsSecretAccessKey`. Ruby and Python share `aws_access_key` but differ on the secret: Ruby says `aws_secret_access_key`, and Python uses the shorter `aws_secret_key`.